**Valid answers lost along with a stale one**

Collecting finished tool outputs and flushing them together can cost you good results in Claude Managed Agents (beta). During a workflow run, the background execution of a program the agent wrote, the server may archive a thread before your answer to it arrives. That late answer can draw a 400, and the server turns down the entire request it traveled in, including results for threads that were still waiting. Isolate the failure by putting a single tool result, such as one `user.custom_tool_result`, in each request.